**`tools.memory_toolset_20261030.configs.name`**

`name` is required in every entry of `tools.memory_toolset_20261030.configs`, the per-tool override list for memory tools in `anthropic_beta_bedrock_agent`. That resource of the Anthropic Terraform provider defines a Managed Agents agent on Amazon Bedrock. The string identifies the memory tool that the entry configures, and each tool may have at most one entry. Available values are "memory_list", "memory_read", "memory_search", "memory_write", "memory_str_replace", "memory_append" and "memory_delete".

```terraform
configs = [
  { name = "memory_read", enabled = true },
  { name = "memory_delete", enabled = false }
]
```